**How the Zoom plugin documents the Team Chat API**

The GitHub repository anthropics/knowledge-work-plugins contains a partner-built Zoom plugin, a Claude plugin for planning, building and debugging Zoom integrations. Inside its rest-api skill is a reference file, `references/team-chat.md`, which acts as the authoritative endpoint inventory for the Zoom Team Chat API. An endpoint inventory is a catalog of HTTP methods and paths, each listed with a short summary and an operation ID. This one mirrors the official Zoom API Hub OpenAPI document for Team Chat.

Two addresses anchor the file. The base URL is `https://api.zoom.us/v2`, and the canonical OpenAPI JSON is https://developers.zoom.us/api-hub/team-chat/methods/endpoints.json. The methods and paths in the inventory are generated from the `paths` object of the official Zoom API Hub.

The file also sets out where a developer should look for other things. Scope names are defined per operation and frequently use granular scope names, so the reference tells the developer to check the API Hub operation page for the exact scopes before implementation. It separates two jobs as well. The Team Chat reference is for endpoint discovery and inventory. The `../examples/` directory is for orchestration patterns and should not be treated as the canonical source of path names.

A developer following this guidance takes the path and method from `references/team-chat.md`, takes the scopes from the API Hub operation page, and turns to `../examples/` for orchestration patterns.